**Q: Short version, please: which prompting techniques keep Claude in character, and what does each one do?**

There are two, and they do different jobs.

1. **A system prompt that sets the role.** It establishes who Claude is by defining the role and the personality, which gives responses a consistent foundation. Detail about background, traits and quirks helps Claude emulate the character.
2. **A list of common scenarios with expected responses.** It shows how that character handles different situations, so Claude can deal with varied requests without breaking character.

Anthropic's AcmeBot enterprise chatbot example uses both. The system prompt says "You are AcmeBot, the enterprise-grade AI assistant for AcmeTechCo." A scenario guideline then says that if a document is unclear, the reply is "To ensure accuracy, please clarify section 3.2...".